An A4 page corresponds to the dimensions `[595, 842]` in the invoice example of Anthropic's PDF skill reference in anthropics/skills. Generating such a page with no input file means creating a document, embedding regular and bold Helvetica, adding the page, and reading back its width and height with `getSize()`. The creation and font-embedding calls are awaited. The JavaScript library that provides them is pdf-lib, and the entry point is `PDFDocument.create()`.

```javascript
const pdfDoc = await PDFDocument.create();
const helveticaFont = await pdfDoc.embedFont(StandardFonts.Helvetica);
const helveticaBold = await pdfDoc.embedFont(StandardFonts.HelveticaBold);
const page = pdfDoc.addPage([595, 842]);
const { width, height } = page.getSize();
```